**For our status notice: is the risky period only the few moments when Helm upgrades the sandbox chart? This is self-hosted Claude Managed Agents on GKE, going to Agent Sandbox `v1beta1`.**

It's wider than that. Sandboxes, the pods where an agent's shell and file tools run, can stop working from the GKE cluster upgrade until the whole move ends. Your notice should cover that full span, including the steps after the chart upgrade.

Three preparations help. Rehearse the move on a staging cluster first. Schedule the real run for a time when few sessions are running. Turn off any automated sync, such as Argo CD's, and leave it off until its source matches the changes that you made during the move.